`received_at` is a required header field on the intake form of the claude-for-manufacturing plugin, the form that the `customer-inquiry-intake` skill emits and the `quote-build` skill consumes. Its type is a timestamp with time zone. The field drives quote turnaround, which is the metric that chain 1, the RFQ-to-quote chain (RFQ meaning request for quote), ships against.